Kwame runs operations at a community health nonprofit. His colleagues like the idea of a funded AI fellow for a year, but he wants to know what the organization itself would have to commit before anyone applies.

Claude Corps, Anthropic's 12-month fellowship that places AI-trained, early-career fellows inside nonprofits, makes several requests of host organizations, and Anthropic presents them as part of what it takes to be a great host. A host names a supervisor for the fellow. It provides systems access. It joins the host community of practice. It also develops a plan for sustaining the work beyond the fellowship year. For Kwame, those four requests become questions for his team: who will supervise, which systems the fellow needs, who takes part in the community of practice, and how the work continues once the 12 months end.